**I keep seeing Anthropic articles labeled Notes from the Field. Those are written from actual customer projects, right, not just internal experiments?**

Yes. Notes from the Field is a series in Claude Resources on claude.com, and its material comes from real customer deployments. The people sharing it are Anthropic's forward deployed engineers, who pass along the best practices they picked up while getting Claude into production. Anthropic describes each post as turning those lessons into steps that your own team can follow. The post marked as the place to start, "How Anthropic's engineers turn ideas into AI agents", covers the process those engineers use to move agents through use case intake, design, evals and sign-off, and into production in large enterprises.